**Side by side: the MCP connector and `input_examples`**

Two Claude API features touch the `tools` array of a Messages API request, yet they answer different needs. The MCP connector gives Claude tools that live on a remote MCP server, with Anthropic making the connection server-side. The `input_examples` field improves how Claude calls a tool by showing it sample inputs.

| | MCP connector | `input_examples` |
|---|---|---|
| Developer's need | Reach remotely hosted tools | Show formats, optional parameters and nested structure |
| Status | Beta | Plain field on a tool definition |
| Beta flag | `mcp-client-2025-11-20` | None |
| Namespace | `client.beta.messages.create(...)` | No beta namespace needed |

A developer whose inventory tools already run on an MCP server wants the connector. A developer whose own `get_weather` tool receives locations in inconsistent formats wants examples instead. For a tool where `location` is required and `unit` is optional, the addition sits beside `name`, `description` and `input_schema`:

```json
"input_examples": [
  {"location": "San Francisco, CA", "unit": "fahrenheit"},
  {"location": "New York, NY"}
]
```

Each element is an example input object for that tool.

Support for examples has limits. User-defined tools accept them, and so do Anthropic-defined client tools. Server tools do not, and neither do the computer use and browser use toolsets.

Examples also lengthen the prompt. One with a few flat values costs about 100 tokens, and one with nested objects costs about 200.